# Worked example: a long afternoon with Claude Code

Dana, on a Max plan, uses Claude Code in the terminal and in VS Code. Her session shows three changes from version 2.1.304, which was released on October 19, 2026.

**Step 1: returning to old work.** Dana tries to resume an inactive conversation about a parser refactor. Claude Code warns her that resuming would use a noticeable share of her 5-hour usage limit, a warning that 2.1.304 introduced on Pro and Max plans. She could resume anyway. She starts a new conversation instead and mentions the earlier refactor, because Claude can look up the previous conversation when she refers to it.

**Step 2: compaction and skills.** The new conversation grows long and is compacted, which condenses it into a summary. As of 2.1.304, Claude Code sends Claude the skill list again after a compaction. Dana then edits one skill and runs:

```
/reload-skills
```

Only new or changed skills are sent, which here means the one that she edited.

**Step 3: background work in VS Code.** Later, in the VS Code extension, a sub-agent runs in the background to update the tests. The chat shows a single status line beneath its Agent card, where earlier versions streamed every step. Dana wants to know which files it touched, so she opens `/tasks` and reads the full transcript there.